**Security review question: if our connector only calls `/mcp`, is that the only endpoint the Claude Enterprise tunnel opens up?**

It isn't. A route, the name-to-URL mapping in a Claude Enterprise MCP tunnel, points at a whole host and port. Every path served there is exposed to Claude and also to any process that can reach the tunnel's proxy. For the route below, that means everything on port 8080 of that host:

```yaml
docs: http://docs-mcp.example.corp:8080
```

The rule for route targets is narrow: point routes only at MCP servers that require OAuth, plus their authorization server when sign-in needs it. An MCP server without OAuth shouldn't get a route.